**Get Federation Issuer**

Get Federation Issuer is the Claude API operation that retrieves one federation issuer. It is a GET request, and the path ends in `{federation_issuer_id}`, the placeholder for the ID of the issuer being fetched.

```
GET /v1/organizations/federation_issuers/{federation_issuer_id}
```

Although the call only reads data, it still requires an OAuth access token with the `org:admin` scope. An Admin API key will not be accepted for this request.